**The `![](<path from flow root>)` reference in eval traces**

`![](<path from flow root>)` is the markdown line that marks an image inside a trace, the per-case transcript written while hill-climbing a Claude-powered app on an eval. The image bytes live in a separate sidecar file, and the reference sits at the spot in the turn where the image appeared. Other binary payloads get an ordinary link. With this layout, the report displays a thumbnail and the analyzer subagent, which proposes each round's change, can open the actual file. Raw base64 stays out of the trace text because it bloats the file and renders as noise.